Switching to `order=desc` partway through a local session transcript while reusing an oldest-first cursor produces a 400 invalid cursor error from the Claude Compliance API, and so does carrying a cursor over to a different session. A 400 Bad Request also follows once 24 hours have passed since the walk's first page. After expiry, the Claude Enterprise organization's client must begin reading that session (one that ran on a user's machine) again, and it sees the retention boundary as it stands now. The restart request omits the `page` parameter.